# Design note: an issue-tracker button that opens a Claude Code cloud session

**Goal.** Each ticket in our issue tracker gets a button that opens Claude Code at claude.ai/code with the ticket's description already in the input box. A cloud session runs Claude Code on cloud infrastructure, so the developer needs no local checkout of the repository. Cloud sessions are available on Pro, Max, Ultra and Team plans, and to Enterprise users whose seat includes Claude Code.

**Mechanism.** The button is a link. Adding query parameters to the claude.ai/code URL fills in the prompt, the repositories and the environment for a new session. Three parameters are accepted:

| Parameter | Alias | Value |
| :- | :- | :- |
| `prompt` | `q` | Text placed in the input box |
| `repositories` | `repo` | `owner/repo` slugs to preselect, separated by commas |
| `environment` | none listed | Name or ID of the environment to preselect |

**Encoding.** Every value has to be URL-encoded, so the tracker must encode the ticket text before placing it in the link. A ticket titled "Fix the login bug" for `acme/webapp` produces this URL, which opens the form with the prompt entered and the repository chosen:

```text
https://claude.ai/code?prompt=Fix%20the%20login%20bug&repositories=acme/webapp
```

**After the task.** The button only needs to handle the start of the work. A cloud session remains live once its pull request exists, so the developer can return to the same chat, paste in failing CI output or a reviewer's comments, and ask Claude to deal with them. A developer who would rather have Claude watch the pull request automatically can use the Auto-fix pull requests feature.